A bookshop manager sends a regular email newsletter and wants to know how it contributes to growth. He is also wary of any tool that might mail his subscribers by accident.

In the marketing-monday skill from Anthropic's Small Business plugin, Mailchimp supplies the email channel to the first step of the weekly growth brief. It brings campaign analytics with revenue attribution, plus audience-growth numbers. One technical detail applies: Mailchimp's `get_capabilities` call needs `user_request` and a `category`. Within this brief Mailchimp is read-only, so nothing is drafted or sent from it. The revenue that Mailchimp attributes to email is reported as the email channel's own claim. It sits beside the platform and CRM numbers and is never blended with them into one figure.